**What Zoom scopes cover meeting invitations, invite links and the questions on a registration form?**

Four granular OAuth scopes apply, as listed in the reference file of the Zoom plugin for Claude in Anthropic's knowledge-work-plugins repository. Getting a meeting invitation takes `meeting:read:invitation`, creating a meeting's invite links takes `meeting:write:invite_links`, and updating registration questions takes `meeting:update:registration_question`. Those three each come with `:admin` and `:master` variants as well. Listing registration questions takes `meeting:read:list_registration_questions`, whose only listed variant is `:admin`, with no `:master` form. Watch the spelling: the update scope ends in the singular `registration_question`, while the list scope ends in the plural `list_registration_questions`.